**What's a vault in Claude Managed Agents?**

A vault is secure storage for environment variables and credentials used by Claude Managed Agents. At runtime, an agent accesses secrets such as API keys as environment variables. That lets it authenticate command-line (CLI) tools and other services without anyone hardcoding credentials into prompts or code. In practice, the API key for a tool lives in the vault, and neither the agent's prompt nor its code has to contain the key. Anthropic announced environment variables in vaults as a public beta on the Claude Platform, alongside scheduled deployments.